The message `something already exists at the memory store's path` tells you that a killed worker left a directory behind on a Claude Managed Agents self-hosted host. The SDK `EnvironmentWorker` (Python, TypeScript, Go) downloads each attached store to `/mnt/memory/<store-name>/`, and the leftover directory blocks the mount. Remove the directory named in the log to clear the error. Any edits in it that had not yet synced to the memory store are lost.